**Q: Three timeout classes show up in our Python repo: `anthropic.Timeout`, `httpx2.Timeout`, `httpx.Timeout`. Which ones are interchangeable for the Claude client?**

The first two. From version 1.0 of the `anthropic` Python package, `anthropic.Timeout` is `httpx2.Timeout`: one class reachable under two names. Either works as the `timeout` argument of the client.

The third is the odd one out. `httpx.Timeout` from the `httpx` package is rejected or fails at request time, since the SDK is now built on `httpx2`. Check the import line before judging a file, though: under `import httpx2 as httpx`, the name `httpx.Timeout` refers to the `httpx2` class and is fine.

Using the SDK's own name avoids importing an HTTP library at all:

```python
import anthropic

client = anthropic.Anthropic(
    timeout=anthropic.Timeout(60.0, read=5.0, write=10.0, connect=2.0),
)
```